**Added to a CVP group on Enterprise but without access**

A member of a Claude Enterprise organization whose role type is anything other than "Custom" does not get Cyber Verification Program access. Moving someone to that role type also limits them to exactly what their custom roles grant. An Owner or Primary Owner decides who makes this move while assigning a tier under Organization settings > Programs, on the step labeled **Choose who changes to Custom**, if it appears.